**Reference entry: `thinking.display` and progress updates on Claude Fable 5.2**

During an agentic turn on the Claude API, Claude Fable 5.2 writes short notes between tool calls that say what it found and what it is doing next. These notes are called progress updates. They are returned as progress-update `thinking` blocks rather than as `text` blocks, and the `display` field under `thinking` decides whether those blocks contain anything readable.

| `thinking.display` value | What the client receives | Conditions |
|---|---|---|
| `"omitted"` | `thinking` blocks with empty text | The default |
| `"updates"` | A short summary of each progress update | Beta; needs the `thinking-display-updates-2026-08-18` header |
| `"summarized"` | The progress updates along with summarized reasoning | An alternative to `"updates"` |

Two conditions have to hold before a user sees an update. The request must use `"updates"` or `"summarized"`, so that the blocks carry text. The client must also render the non-empty `thinking` blocks that sit between tool calls. An application that prints `text` blocks and discards everything else can look silent for the length of a long turn, and at the default setting there is no update text to print even if it keeps the `thinking` blocks.

Claude Fable 5.2 does sometimes write little for the user during a long run of tool calls, and it may make its first tool call without announcing its plan. When users report either symptom, the delivery path comes first in the diagnosis: confirm that the updates reach the client before changing anything else. The priority of this work depends on the product, since frequent updates matter most in interactive settings.